Someone who spots an error or a gap in the docs for the Claude Platform command-line tool is asked to suggest the change by opening an issue. The pages in question are published at platform.claude.com/docs/en/api/sdks/cli, and they cover the CLI called `ant`. Both the address and the instruction to file an issue come from `CONTRIBUTING.md` in the anthropics/anthropic-cli repository on GitHub.